The rules in AGENTS.md for the "Ship Your First Managed Agent" workshop (anthropics/cwc-workshops) limit which files the coding agent may touch. It edits `agent.py` only, plus the files listed under Optional changes when the learner asks. Four files are fixed: `provided.py`, `state.py`, `check.py` and `cleanup.py`. The agent must not open `solutions/`, which is the answer key, and is told to work from the stub comments and the installed `anthropic` package instead.